Marta maintains an internal Go dashboard for her company's IT team. To work with the company's Claude organization, she wrote raw HTTP requests by hand, because her pinned client library, version 1.60.0 of anthropic-sdk-go, had nothing for the job. She wants to delete that glue code.

The Anthropic Go SDK added support for Organization API endpoints in version 1.67.0, released on 2026-08-26, so Marta needs 1.67.0 or later. If she wants the endpoints in their generally available form, she should go further: version 1.77.0 (2026-09-30) reported that the Organization API endpoints were now GA.

Version 1.67.0 carried two other additions. It added the `updates` thinking display mode, which was in beta, and it filled in `anthropic-beta` values that had been missing from the SDK.